**Q: SDKAuth returned SDKERR_SUCCESS in my Zoom Windows app, so I'm authenticated now, correct?**

Not yet. In the Zoom Windows Meeting SDK, `SDKERR_SUCCESS` from `SDKAuth` only means that the call was made. The real result arrives later through the `onAuthenticationReturn` callback, and your app must wait for it. The example in the Zoom plugin for Claude, in Anthropic's knowledge-work-plugins repository, shows the gap: after a successful call it prints "SDKAuth called successfully, waiting for callback...". Its `g_authenticated` flag becomes true only when the callback delivers `AUTHRET_SUCCESS`. The callback can instead report a failure, such as `AUTHRET_JWTTOKENWRONG` for an invalid JSON Web Token. While waiting, the app has to process Windows messages, which the guide marks as critical for SDK callbacks.